**Group members: org-data scope or user-data scope?**

*Groups feel like organization structure, so I expect `read:compliance_org_data` to cover their member lists in the Compliance API too.*

That expectation is wrong for member lists. The Compliance API divides its directory and settings endpoints between two scopes on the Compliance Access Key:

| Scope | Endpoints |
| --- | --- |
| `read:compliance_user_data` | User, user-preference (beta, Claude Enterprise only), and group-member endpoints |
| `read:compliance_org_data` | The remaining directory and settings endpoints |

Group members fall in the first row, so `read:compliance_org_data` alone does not reach them. Since walking a directory usually means going from organizations to the people inside them, a key meant for directory enumeration should be created with both scopes. Listing an organization's users without `read:compliance_user_data`, for example, returns 403 Forbidden.